A wedding stationery service wants Claude to lay out invitations using a folder of style rules and sample artwork. The folder zips down to 22 MB but takes up 41 MB unpacked, and the developer also hopes to attach all 26 of the shop's theme folders to every call.

Such folders become custom Agent Skills: bundles of instructions, scripts and resources that Claude uses through the code execution tool. Both plans break a limit. An upload is capped at 30 MB, measured across all files together in uncompressed form, so the 22 MB zip size does not count and the artwork must be trimmed. One Messages API request can name at most 20 Skills in its `container` parameter, so 26 themes cannot go together. The developer should list only the themes relevant to each order, since unused Skills also affect performance.